**Milestones: Thomson Reuters and Anthropic**

**More than 175 years of history.** Thomson Reuters is a global content and technology company. Its AI work covers legal, tax, accounting, compliance and other high-stakes professional workflows. Westlaw and Practical Law provide legal research and practical guidance, and CoCounsel Legal is the company's professional-grade legal AI platform.

**Four years before July 2026.** Joel Hron, now CTO, joined when Thomson Reuters acquired his startup. He and his team judge a new LLM (large language model) by whether its work can survive the level of professional review lawyers apply before they rely on something.

**The start of the partnership (undated).** Thomson Reuters became one of Anthropic's earliest enterprise customers. A benchmark did not decide the matter, according to Hron. "The number one thing that spoke to us was Anthropic's approach to building enterprise AI," he said, naming transparency, safety and responsible AI development. Deep research in legal, which the two companies built together, was the first proof point.

**The CoCounsel Legal rebuild (undated).** The platform once ran separate skills in sequence. On the Claude Agent SDK it now plans, delegates and orchestrates across tools and content sources in real time, and the professional states the outcome instead of dictating every step. Anthropic's article says customer data stays protected and is not used to train third-party models.

**July 8, 2026.** This is the date on Anthropic's article "Working at the frontier: How Thomson Reuters builds AI for high-stakes professional work." It explained why Hron regards Claude Fable 5 as a critical evolution in what AI can do for knowledge work, and it named Claude Platform, Claude Enterprise and Claude Code as the products involved.